**Removing transcript versions without read access**

Versions under `transcripts/` can be listed and deleted by a role whose policy has no `s3:GetObject` permission. That is how the Amazon S3 Terraform file configures the transcripts role for a customer-held bucket in Claude Platform's Enterprise Frontier Safeguards (EFS). `TranscriptsRemovalListsVersions` allows the listing, and `TranscriptsRemovalDeletesVersions` allows `s3:DeleteObjectVersion`. Each applies only when the request's `aws:SourceIdentity` equals `anthropic-efs-transcripts-removal`.

```hcl
{
  Sid      = "TranscriptsRemovalListsVersions"
  Effect   = "Allow"
  Action   = "s3:ListBucketVersions"
  Resource = local.bucket_arn
  Condition = {
    StringEquals = { "aws:SourceIdentity" = "anthropic-efs-transcripts-removal" }
    StringLike   = { "s3:prefix" = "transcripts/*" }
  }
},
```